Browsing the bucket that stores Claude safety data for a museum audio-guide app, a developer notices new files landing under `inventory/` each day. Nobody on the team remembers scheduling such a job.

The setup file for customer-owned storage did it. In this part of Enterprise Frontier Safeguards (EFS), a Claude Platform beta, the file configures S3 Inventory on the bucket. Daily reports cover the `slab/` and `media/` prefixes, and Amazon S3 delivers them under `inventory/` in that same bucket.

Two further reports cover the matching prefixes under `safeguards-data/`, and those arrive under `safeguards-data/inventory/`. The bucket policy permits Amazon S3 to deliver the reports, and a lifecycle rule expires them after 14 days, so the developer has no cleanup job to write.